**Last quarter we compared speed tweaks for our Claude API pipeline, and afterward nobody could say whether we'd picked the criteria before or after seeing the winner. How do we avoid that this time?**

Fix the order in which things get written. A measured latency search, where many changes are weighed on an eval in stages, puts the plan and the decision rules into the report file before the first comparison. From then on, each stage's results are recorded before anyone reads the next stage's results. That sequence keeps a rule from being chosen after its result is known.

Rules can still change along the way. When one does, write the reason beside the changed rule, so a reader of the report sees why it moved.